**Can I assign Claude Enterprise roles person by person? And we have groups inside groups in our identity provider. Will those carry over?**

Role-based access controls (RBAC) on Claude Enterprise reference groups, not individual users, so create your identity provider (IdP) groups before you configure RBAC. As for groups inside groups, nested IdP groups are not supported, and only direct members of a group sync. If a user belongs to a subgroup that sits inside the group you sync, that indirect membership won't come through. When you prepare groups for a Claude Cowork rollout, make each person a direct member of the group that should carry their role.